**Reference: the tools in the Unify plugin for Claude**

The Claude marketplace listing for Unify, a plugin for prospecting and outbound work, names 24 tools. The listing gives them alphabetically. Sorted by the noun in each name, they fall into five groups.

**Objects, attributes and attribute options (nine tools).** Each of these three nouns has a create, a get and a delete tool:

```
create_object
get_object
delete_object
create_object_attribute
get_object_attribute
delete_object_attribute
create_object_attribute_option
get_object_attribute_option
delete_object_attribute_option
```

**Object records (four tools).** Records have the same three verbs, plus a tool whose name begins with `find_unique`:

```
create_object_record
get_object_record
find_unique_object_record
delete_object_record
```

**Sequences and enrollments (four tools).** Three names refer to a sequence enrollment, and one refers to the sequence itself:

```
create_sequence_enrollment
get_sequence_enrollment
delete_sequence_enrollment
delete_sequence
```

**Tasks (three tools).** This is the only group with a `complete` verb:

```
create_task
complete_task
delete_task
```

**Agents and the remainder (four tools).** Two names refer to agents, `list_agent_runs` and `cancel_agent`. The last two tools, `answer_question` and `get_me`, share no noun with any other group.

Adding the groups gives nine, four, four, three and four, for a total of 24. More than half of the names, 13 in all, contain the word `object`: the nine in the first group and the four record tools. The similar names are easy to confuse, so note that `delete_sequence` and `delete_sequence_enrollment` are separate tools, as are `get_object` and `get_object_record`.